An external API changes the shape of its response months after an eval for a Claude API agent was written. The agent reports the new response accurately and the grader fails it, because the expected answer still describes the old one. Cases about prices, dates or library versions can decay the same way. Asking for the last verification date of the reference answers exposes the problem, and Claude Platform's eval health checklist calls this check staleness.